**Questions and answers: what srt's Windows profile grant keeps out**

These answers concern the profile read grant in the Windows (alpha) support of Anthropic Sandbox Runtime (`srt`), which lets sandboxed commands read selected profile directories and denies protected paths.

*Is the whole `.pulumi` or `.fly` directory excluded?*
No. Both tools install themselves beside their token file, so the exclusion covers only `.pulumi\credentials.json` and `.fly\config.yml`. They belong to a group of token locations that also includes GitHub Copilot, doctl, Composer's `auth.json`, `.gem\credentials`, `.pgpass`, `.databrickscfg`, `.boto`, `.s3cfg`, `.kaggle`, `.oci`, `.railway` and `.supabase`.

*Are browser, mail and password-manager data covered?*
Yes. The list has `User Data` for Chrome, Edge and Brave (all channels), Chromium, Vivaldi and Yandex Browser; Opera's directories; Firefox, SeaMonkey and Thunderbird profiles; `EBWebView` directories under `%LOCALAPPDATA%\<app>` and `%LOCALAPPDATA%\Microsoft\<app>`; and 1Password, Bitwarden, KeePass and KeePassXC.

*What if `.config` is a link into `dotfiles`?*
The grant never writes on a junction or symbolic link or grants through one, but the exclusion follows it. A target inside the profile is excluded in the link's place, or becomes a directory of which only the right children are excluded, and its real location is recorded with the grant. Links are resolved one at a time and only while they remain on the machine's drives. One leading to a network share is reported and not followed.

*Where is the library's CA key?*
It is in `%ProgramData%\sandbox-runtime`, outside the profile. The state directory `%LOCALAPPDATA%\sandbox-runtime` is protected, as is packaged applications' data in `%LOCALAPPDATA%\Packages`.

*What about loose files and unlisted directories?*
Apart from `.npmrc` and `.gitconfig`, other files directly in the profile directory are excluded. Directories the list does not name go ungranted without being denied.